**Worked example: checking Agent Skills support before building**

A developer plans a service in which Claude produces Excel and PowerPoint files through the Messages API. She intends to use Agent Skills, reusable packages of expertise that Claude applies when relevant, and checks the facts first.

*Which platform?* Her team currently calls the Claude API and may later move to a cloud provider. Agent Skills are stable on the Claude API, and also on Claude Platform on AWS, Claude Models on Google Cloud (Anthropic managed) and Microsoft Foundry (hosted on Anthropic).

*Which model?* She wants to compare `claude-sonnet-5-6` with `claude-haiku-5-5`, and both support Agent Skills. Her other Sonnet options are `claude-sonnet-5-5`, `claude-sonnet-5` and `claude-sonnet-4-6`, and the other supported Haiku model is `claude-haiku-4-5-20251001`. Among Opus models she could pick `claude-opus-5-6`, `claude-opus-5-5`, `claude-opus-5`, `claude-opus-4-8`, `claude-opus-4-7`, `claude-opus-4-6` or `claude-opus-4-5-20251101`. Support also extends to `claude-fable-5-2`, `claude-fable-5-1` and `claude-fable-5`, and to `claude-mythos-5-2`, `claude-mythos-5-1`, `claude-mythos-5` and `claude-mythos-preview`.

*How is data retained?* For her architecture notes, she records that Skill data is kept under standard policy and that the feature is not eligible for zero data retention (ZDR).

*What goes in the request?* Excel and PowerPoint are both covered by Anthropic's pre-built Agent Skills. She will name each one in `container.skills` by `type` and `skill_id`, and add the code execution tool, whose container is where the Skills run.